**I'm new to Claude Code and got "API Error: Connection lost mid-response. The response above may be incomplete." Do I have to retype my whole request?**

No. That notice means the stream failed while Claude was answering, and Claude Code kept the output Claude had completed instead of throwing the turn away. In an interactive session, the recovery is a one-word reply:

```text
continue
```

If you ran Claude Code in non-interactive mode with `-p`, wait until the connection is stable, resume that session, and send `continue` there to pick the turn back up. The same recovery covers every variant of the notice ending in "The response above may be incomplete", whether the cause was a dropped connection, a server error or your computer going to sleep.